An operations engineer wants her MCP server to let clients look up one configuration value at a time by its key. She has seen FastMCP tools receive the object that offers logging and progress reporting, and she wonders whether a plain data lookup can receive it too.

It can, as the Python guide in Anthropic's mcp-builder skill shows. In FastMCP, the high-level framework of the MCP Python SDK, a resource exposes data at a URI template, and its function may also take a `Context` parameter. The guide's example exposes configuration this way:

```python
@mcp.resource("config://settings/{key}")
async def get_setting(key: str, ctx: Context) -> str:
    '''Expose configuration as resources with context.'''
    settings = await load_settings()
    return json.dumps(settings.get(key, {}))
```

The `key` argument matches the template placeholder, and `ctx` sits beside it. The function returns the value as a JSON string, using an empty dict when the key is missing.